# Configuration review: a draft Claude for Government connector

An organization owner drafted a connector, the link between Claude and an MCP (Model Context Protocol) server, for an internal search service. A colleague reviewed these settings.

```
Authentication:  OAuth (pre-registered app)
Scope:           Mail.Read
Apply to:        Claude Desktop, Microsoft 365
Tool policy:     every discovered tool switched on
```

**Scope: change it.** `Mail.Read` is a Microsoft Graph scope, and Graph scopes would hand the connector's server access to members' Microsoft 365 data. Use the scope that the search server's own API expects. For an app registered in your tenant, an `api://` scope is an example.

**Apply to: untick Microsoft 365.** That box is the Claude for Microsoft 365 add-in. A connector that uses OAuth can't be delivered to it, and neither can a connector with a tool switched off.

**Tool policy: confirm that "on" is what you want.** On Claude Desktop, a switched-on tool asks for approval on each use by Claude, with no lasting approval offered. Members will find the permission control locked, with **Permission set by your admin** on hover. Tools with the **Widget tool** badge are the exception and act as unlisted.

**Widgets: check their buttons.** If this connector shows widgets, its interactive pages in Claude Desktop, they can use only unlisted tools and switched-on tools with the badge, and they use those without asking the member. A button that relies on another listed tool will fail until you remove that tool's row, which drops your rule for it.

**Tool list: add anything missing.** The list came from discovery, a best-effort attempt made from your own browser. Many servers can't be reached by it, for instance those on a private network or requiring authentication. You can always add tools by name on the next step.